**Q: Moving from Seedance R2V to Kling 3 Pro in QuickDesign. Should my prompts be wordier?**

Yes, the QuickDesign skill for `@quickdesign/cli` recommends exactly that, and its advice is "Be more verbal." The reason is that Kling 3 Pro has no `@Image1` reference grammar, the prompt tags that point at a specific reference image. Without those tags, descriptive prompts carry more weight in Kling 3 Pro than they do with Seedance 2.0 R2V (reference-to-video). Kling 3 Pro takes only a single `--image` input, so a prompt written around `@Image1` tags needs rewriting as a scene description in words. The skill also says that action and motion verbs are fine in Kling 3 Pro prompts, unlike in Seedance.